An administrator who registers their own OAuth client for a remote (`http` or `sse`) MCP server in Claude Desktop on 3P can list which issuer URLs the sign-in is allowed to use. That list is written as a JSON array of strings inside the `managedMcpServers` entry's `oauth` object, under the key `authorizationServer`, when the mode is `byo` ("Bring your own client"). A preset fills it in ahead of time. Without one, the admin of the identity provider (IdP) is the person to ask for the issuer URL.